Lucía, a university department administrator, reads her mail in a browser tab on a laptop whose update reminders she has dismissed for months. She asks Claude what the attached budget spreadsheet says, and it cannot read the file. Searching her mailbox and revising the reply she has open fail too.

Her browser version is a cause worth checking. In Outlook on the web, Claude for Outlook may be unable to search, read attachments, or change an open draft when Chrome or Microsoft Edge is at version 137 or earlier.

The remedy is to update the browser to the latest version and then restart it. If Lucía cannot update the browser herself, she should ask her IT administrator. Should the trouble remain in a current browser, a content blocker such as an ad blocker can have the same effect.